Six reviewer agents read a game studio's full quest script simultaneously, checking lore, pacing, humor, difficulty, dialogue and continuity. Each builds its own prompt, with a role description placed ahead of the script. Input tokens make up most of the bill, and nothing seems to be reused.

Claude API prompt caching matches on the exact bytes of a prompt prefix. N parallel workers that each assemble a slightly different prompt over the same context write N separate cache entries and read none of each other's.

When input cost dominates, two designs turn those writes into reads. One uses fewer lanes over a byte-identical shared prefix, with the script first and the reviewer-specific instructions after the `cache_control` breakpoint. The other has one worker make N sequential passes. Parallel lanes must also be staggered, since an entry is readable only after the first response begins streaming.